A travel-booking agent already lets Claude carry on while a slow fare search runs on a partner system. Next, the team wants the server to handle falling back to another model, and wonders whether the whole setup has to be marked as beta.

The background search uses async tools on the Claude Messages API: a `tool_result` with `status: "running"` now, the real result later, and a wait tool declared in `tools`. On their own, async tools work with the ordinary `client.messages.create` call and need no beta header.

Server-side `fallbacks` is a beta feature, and it is what changes the request. To use it, or another beta feature, together with async tools, call `client.beta.messages.create` and send the beta header belonging to that feature. No extra header is added for async tools. Without any beta feature in the request, neither the beta call nor a header is needed.